The mTLS (mutual TLS) client certificate and key files, located through `CLAUDE_CODE_CLIENT_CERT` and `CLAUDE_CODE_CLIENT_KEY`, are first read when Claude Code starts. Startup isn't the only time: Claude Code re-reads both files each time it applies settings. One example is an organization changing the `env` block in managed settings while a session is running.